Anyone on a paid Claude plan who wants Claude to work inside the browser, for instance to sort through marketing emails in Gmail, can use Claude in Chrome. Access is open to every paid plan user. The person adds the extension to Chrome and logs in using their Claude account. For faster access later on, it helps to pin the extension so that it sits on the browser toolbar.